A game studio's nightly build script lists available Claude models with Anthropic's `ant` command-line tool. The script puts the key right in the command. One morning the job stops with `flag provided but not defined`.

The build machine has moved to `ant` CLI 2.0.0, which removes `--api-key` and `--auth-token`. A value typed on the command line shows up in shell history and process listings, and both flags had printed a deprecation warning since v1.27.0.

| Removed flag | Replacements |
| --- | --- |
| `--api-key <key>` | `ANTHROPIC_API_KEY`, `--api-key-stdin`, or `ant auth login` |
| `--auth-token <token>` | `ANTHROPIC_AUTH_TOKEN` or `--auth-token-stdin` |

For this script, moving the key into an environment variable is a small edit:

```bash
# Before
ant --api-key "$KEY" models list

# After
export ANTHROPIC_API_KEY="$KEY"
ant models list
```

Any other studio script that passes a token as a flag needs the matching change from the second row.